**Which request triggered this agent turn?**

To connect agent work to the call that caused it, look one level up in the OpenTelemetry trace. Claude Managed Agents records every Sessions API request as a span, and a turn started by a request sits under that request's server span. A message sent with `sessions.events.send`, for example, gives an `anthropic.sessions.events.send` server span with the turn beneath it. Expect the parent to finish first in some cases, while the child continues. That child is the turn span, `anthropic.session.turn`.